How can a client tell what a dynamic workflow run is doing in Claude Managed Agents (beta), given that it sees neither the workflow nor the agent's calls that start and manage runs? It reads events, and there are two ways to get them: watch the stream of the session's primary thread, or list the session's events. Waiting for a webhook won't work, because these events have none. Their types all match `workflow_run.*`, for example `workflow_run.phase_started` and `workflow_run.status_idle`.